Two environment variables, `LIMBLE_CLIENT_ID` and `LIMBLE_CLIENT_SECRET`, are set in the environment where the connector runs, and they hold the client ID and secret that travel as the `Limble-Client-ID` and `Limble-Client-Secret` headers. Those credentials come from an API key generated at Settings → Configuration → API Keys by someone with the Super User role, and the secret is displayed only one time. These are the steps that the `custom-connector` skill in Anthropic's Claude for Manufacturing plugin gives for setting up Limble's hosted MCP.